**`initial_events`: size limit and validation**

`initial_events` is optional on CreateSession in Claude Managed Agents (beta, header `managed-agents-2026-04-01`). Supplying it sends events at creation and starts the agent loop in that same call. It holds at most 50 events, limited to `user.message` and `user.define_outcome`. Validation is all-or-nothing, so the list is accepted or rejected as a whole.

```json
{
  "agent": "agent_abc123",
  "environment_id": "env_abc123",
  "initial_events": [
    { "type": "user.message", "content": [{ "type": "text", "text": "Summarize the open issues." }] }
  ]
}
```